Promising results for engineering productivity came from an early test at L'Oréal that involved 30 to 50 developers. The tool being tested was Claude Code. This assessment comes from the Claude customer case study "L'Oréal advances conversational analytics with Claude," which described the testing at the cosmetics company as early.